**Filtering Bedrock memory stores by creation time**

Narrowing a list of Claude memory stores on Amazon Bedrock to a period of time takes a lower bound, an upper bound, or both, written as date-time strings. The lower bound, meaning "created at or after this time" (inclusive), is the query parameter `created_at[gte]`. The upper bound, meaning "created at or before this time", is `created_at[lte]`. Both are optional on the beta List Memory Stores (Amazon Bedrock) endpoint.

```
GET /anthropic/v1/memory_stores?created_at[gte]=2026-03-01T00:00:00Z&created_at[lte]=2026-03-31T23:59:59Z
```